A parking-reservation startup keeps a wiki page titled "never delete these blocks," meant to stop anyone from wiping the support channel where Claude has built up memory. A developer wonders whether something sturdier than a wiki exists.

Claude Tag's Terraform channel resource, `anthropic_beta_claude_tag_slack_channel`, already has a guard. Its `deletion_protection` argument is on by default, and that includes channels brought in by import. While it's `true`, the plan fails for all three actions that would destroy the resource: running `terraform destroy`, deleting the resource block, and changing the `slack` argument.

The guard matters because destroying the resource removes the channel from Claude Tag, sessions and memory included, with no undo. It has limits: a `removed` block and `terraform state rm` still go through. The Claude Tag API is a beta available to Claude Enterprise organizations only.